**Does a subagent forget everything after it reports back?**

*I assumed delegation in Claude Managed Agents was fire-and-forget, so my coordinator would have to explain the whole task again if it wanted more detail from a helper. Is that right?*

That assumption is mistaken. In a multiagent session of Claude Managed Agents (beta), each agent works in a thread, meaning its own context-isolated event stream and conversation history, and threads are persistent. The coordinator, the agent that delegates the work, can send a follow-up to a subagent it called earlier, and that subagent still has its prior turns.

For example, if a subagent researched one sub-question and the coordinator later wants a point expanded, it can ask the same subagent, which continues from its existing history.